**Empty braces that carry a choice: union variants in a Managed Agents request**

Some parameters of Claude Managed Agents accept one of several shapes. Anthropic's Go SDK, where the feature sits under `client.Beta`, models such a parameter as a struct with one `Of...` field per alternative. The caller assigns a pointer to the wanted field. The call that starts a session contains two of these unions. It presumes that an agent and an environment were both created earlier.

```go
session, err := client.Beta.Sessions.New(ctx, anthropic.BetaSessionNewParams{
    Agent: anthropic.BetaSessionNewParamsAgentUnion{
        OfBetaManagedAgentsAgent: &anthropic.BetaManagedAgentsAgentParams{
            ID:      agent.ID,
            Version: anthropic.Int(agent.Version),
        },
    },
    EnvironmentID: environment.ID,
    Title:         anthropic.String("Quickstart session"),
    AsyncTools: anthropic.BetaManagedAgentsSessionAsyncToolsParamsUnion{
        OfEnabled: &anthropic.BetaManagedAgentsSessionAsyncToolsEnabledParams{},
    },
})
```

The first union, `Agent`, points to a struct that holds data: an ID and a version. (Go SDK 2.16.0 and earlier call this variant `OfBetaManagedAgentsAgents`.) The second, `AsyncTools`, has the type `anthropic.BetaManagedAgentsSessionAsyncToolsParamsUnion`, and its chosen variant points to a struct with nothing between the braces. Setting `OfEnabled` is itself the instruction, and it turns on async tools for the session being started.

An agent's toolset uses the same device. There, `OfAuto: &anthropic.BetaManagedAgentsAutoPolicyParam{}` selects the `auto` permission policy, which is available from Go SDK 1.72.0. The remaining variants in a minimal agent definition point to structs with fields: `OfAgentToolset20260401` leads to the toolset's `DefaultConfig` and `Configs`, while `OfWebFetch` and `OfWebSearch` each lead to a struct with an `Enabled` value. In every case the ampersand matters, because the `Of...` field takes a pointer.